Head office at a bakery franchise wants a table of Claude usage per project and per model across all franchise organizations. A three-day version of the query fits the limits for a single franchise's key, but the parent organization's key returns a `400` error. In Claude Platform's usage and cost reports (beta, header `analytics-usage-cost-2026-08-24`), a parent key that groups by `claude_project_id` is held to the first row of the project grouping limits:

* The range is 31 days at most.
* `time_bucket_width` is `1d` or not set.
* `group_by[]` holds no other dimension, such as `model`. `cost_type` and `token_type` don't count as other dimensions.

Removing `model` brings the request within these limits. Every organization that the request reads must also have access to project tags, and `ending_at` is required if `time_bucket_width` is set.